# Questions and answers: denied calls in unattended Claude Code runs

**What does `--permission-mode` do in a `claude -p` run?**
It gives the whole non-interactive session a permission baseline, so you don't have to list tools one by one in `--allowedTools`. Values include `auto`, `dontAsk`, and `acceptEdits`. For instance, `claude -p "Apply the lint fixes" --permission-mode acceptEdits` applies lint fixes with `acceptEdits` as that baseline.

**Is `--permission-prompts none` another permission mode?**
No, it is a separate flag that can accompany a mode. With it, Claude Code first applies your permission rules and the permission mode. A call left needing approval after that is denied without consulting the permission host, unless a `PermissionRequest` hook allows it.

**What is a permission host?**
It is an Agent SDK app that provides a `canUseTool` callback, or an MCP tool passed through `--permission-prompt-tool`. Runs with a host are where `--permission-prompts none` matters most. When neither the flag nor the `permissions.denyInsteadOfPrompting` setting is in place, the run waits for the host's answer to every permission request.

**Where does `dontAsk` fit?**
`dontAsk` is a permission mode under which Claude Code denies every call that would otherwise prompt, making it useful for locked-down CI. A mod you installed may still approve some of those calls. Most calls that match `--allowedTools` entries run as usual, though some are denied anyway.

**How can I see what `--permission-prompts none` denied?**
Add `--output-format stream-json`. Denials arrive as `permission_denied` system messages, and the `permission_denials` field of the final result message lists them.